**Pinning who signed an MCP tunnel release**

The accepted signer of a Claude Enterprise MCP tunnel release is the `publish.yml` workflow on the `main` branch of `anthropics/mcp-gateway` or `anthropics/tunnel` on GitHub. cosign 3 or later is told this through `--certificate-identity-regexp`, paired with `--certificate-oidc-issuer`, as in this signature check of the chart:

```bash
cosign verify \
  --certificate-identity-regexp '^https://github\.com/anthropics/(mcp-gateway|tunnel)/\.github/workflows/publish\.yml@refs/heads/main$' \
  --certificate-oidc-issuer https://token.actions.githubusercontent.com \
  us-docker.pkg.dev/anthropic-public-registry/charts/tunnel@<chart-digest>
```

The provenance check takes the same two options. That identity may change in the future; when it does, look to the MCP tunnel releases page for the updated regexp.